A team with a high request volume on the Claude API should avoid pointing all of it at `claude-opus-5-6` in a single switch. Shift the load in stages instead. Moving heavy traffic gradually is part of migrating Messages API code to Claude Opus 5.6 on the Claude API, and it applies no matter which Opus or Sonnet model handles that traffic today.